A used-bookstore network has a chat box where shoppers ask for reading suggestions. It also has a backlog of several hundred thousand listings that need short summaries, with no one waiting on any particular one. The current plan is a loop that pushes every listing through the same call as the chat box.

The Claude API has a separate endpoint for each workload. The chat box is a conversational interaction, which is what the Messages API is for:

```http
POST /v1/messages
```

The backlog fits the Message Batches API, which processes large volumes of Messages requests asynchronously:

```http
POST /v1/messages/batches
```

Batching brings a 50 percent cost reduction. Because the processing is asynchronous, it suits the listing summaries, while the shopper's live conversation stays on the Messages API. Both paths sit under the base URL `https://api.anthropic.com`.